**Remote Control login handling before Claude Code v2.1.238**

`Signed out of Claude` is the cause that Claude Code now names when Remote Control stops because you signed out on the machine. Before v2.1.238, those cases were reported as `JWT refresh failed: no OAuth token — run /login`. Earlier versions also treated an unanswered login refresh differently: as soon as one refresh of the saved claude.ai login got no answer, Claude Code stopped Remote Control with `Claude.ai login expired — run /login to restore Remote Control`.